To deploy an MCP tunnel on Claude Platform (research preview) without hand-copying a long-lived secret, you need a Workload Identity Federation rule that carries the `workspace:manage_tunnels` scope. With that rule in place, the `setup` binary can authenticate to the Tunnels API and retrieve the tunnel token. It also creates the CA and server certificate on your side and registers that CA with Anthropic. This way of provisioning credentials is named programmatic access, or the programmatic flow.